Did the Claude API send `"stop_sequence"` as `null`, or leave it out? In the Anthropic Python SDK, `response.stop_sequence is None` is true either way, since documented fields become `None` whether they were null or omitted. A second test settles it: look for the field's name in `model_fields_set` on the response model. A name that isn't there marks a field that the API never returned.

```python
response = client.messages.create(
    model="claude-opus-5-6",
    max_tokens=1024,
    messages=[{"role": "user", "content": "Hi there"}],
)
if response.stop_sequence is None:
    if "stop_sequence" in response.model_fields_set:
        print("null")
    else:
        print("missing")
```